"Why does it go and fetch the file when I already told it which one I mean?" A school librarian put that question to Tomás, the volunteer who maintains the library's Claude-based helper. Each time she names a reading list, Claude makes a tool call to get the text before it answers.

Tomás can expose the reading lists as resources on his Model Context Protocol (MCP) server. MCP resources are data that an application fetches through its MCP client and includes in the prompt itself. The key advantage over tool calls is that Claude receives the document content directly in the prompt, so no tool call is needed to access it. Interactions become faster and more efficient. When the librarian references a list, the application reads that resource and sends its text to Claude together with her question.